You pick a new bucket name, with a separate key and roles, in two situations: no other Anthropic organization has used your AWS account, or a retry didn't clear the failure. The retry comes first when another organization has used the account, which you may keep; check that the setup file was deployed for this bucket and activate again. These steps answer the `already_registered` check on Amazon S3 External Storage, the Admin API's customer-owned storage for Enterprise Frontier Safeguards (beta). A repeat failure on the new bucket goes to your Anthropic account team.